A `<scratchpad>` paired with "reason step by step" was one target of the Claude Code command `/claude-api prompt-audit` in a support-desk example aimed at Claude Opus 5. The audit said this scaffold is now a request parameter rather than prose, and it grouped it with a rigid script:

```text
3. The reasoning scaffold and the 6-step script fight the model rather than
   steer it. <scratchpad> + "reason step by step" is now a request
   parameter, not prose; the mandatory 6-step procedure plus "investigate
   fully even when the ticket looks simple" forces four tool calls on a
   "where's my package" ticket.
```